`--aws-sigv4 "aws:amz:$AWS_REGION:bedrock-mantle"` is the curl option that Anthropic's beta example uses to authenticate a Claude Messages API call on Amazon Bedrock with AWS SigV4, in place of an Anthropic API key. The access key ID and secret go in `--user`, and the session token goes in the `x-amz-security-token` header. `Content-Type` and `anthropic-version` are sent too.

```bash
curl https://bedrock-mantle.$AWS_REGION.api.aws/anthropic/v1/messages \
    -H 'Content-Type: application/json' \
    -H 'anthropic-version: 2026-10-21' \
    --aws-sigv4 "aws:amz:$AWS_REGION:bedrock-mantle" \
    --user "$AWS_ACCESS_KEY_ID:$AWS_SECRET_ACCESS_KEY" \
    -H "x-amz-security-token: $AWS_SESSION_TOKEN" \
    -d '{"max_tokens": 1024, "messages": [{"content": "Hello, world", "role": "user"}], "model": "anthropic.claude-opus-5-5"}'
```